Back from a trade fair, a kitchen-fitting salesman has a business card, an email from a prospect and a page of scribbled notes with four names. He wants them all in GoHighLevel, but he suspects he met two of these people last year and does not want them entered twice.

The `add-contacts` skill in MakeBox AI's Contact Manager for GoHighLevel plugin for Claude fits this case. It adds one new GoHighLevel contact or a small pasted list, and a business card, an email or notes are the kinds of material it is described as taking. The order of steps matters to him: the skill checks for people who already exist before it adds anyone. It is meant for requests to add, create or save a contact, so he can paste the details into the chat and ask to save them.